A systems administrator builds a lean Linux image for the agency's research programmers, stripping out every package nobody asked for. Later she learns that Claude's commands on those machines may not be confined the way they are on the team's Macs.

The cause is two missing dependencies. On Linux, the operating-system-level sandbox that wraps shell commands in Code sessions of Claude Desktop on Claude for Government needs both `bubblewrap` and `socat`. Each workstation must have the pair installed, following the prerequisites in the Claude Code documentation. When one of them is absent, or when the sandbox fails to start, shell commands can run unsandboxed, the same way they do on Windows, which has no such sandbox. Adding both packages to the base image gives each workstation what the sandbox requires.